A board-game rules assistant stores replies as plain strings in an untyped list. Its Python developer is restructuring that storage so older talk can be summarized while recent answers stay exact.

The example for keep-tail compaction on Claude Platform (beta) offers a template. The history is typed with `BetaMessageParam`, and each reply's `content` is stored whole:

```python
from anthropic.types.beta import BetaMessageParam

history: list[BetaMessageParam] = []
history.append({"role": "user", "content": question})
response = client.beta.messages.create(
    model="claude-opus-5-6",
    max_tokens=8192,
    system=SYSTEM,
    betas=["compact-2026-09-04"],
    messages=history,
)
history.append({"role": "assistant", "content": response.content})
```

The compaction call in that example reuses `system=SYSTEM`, `model="claude-opus-5-6"` and the beta header. Its differences are `max_tokens=16000` in place of `8192`, only the older messages in `messages`, and the added `compaction={"type": "summarize"}`. Storing whole replies lets kept turns be resent exactly as they are, thinking blocks included.